**Deny on a custom tool call**

Deny is one of the decisions the server can record in `evaluated_permission` on an `agent.custom_tool_use` event, the event that brings a client-run custom tool call to the API client in Claude Managed Agents (beta, header `managed-agents-2026-04-01`). It means the client does not run the tool. The server closes the call itself with an error result, and the agent continues. Should the client send a result for that id anyway, it has no effect.